**What depends on `issuer` when I publish split metadata?**

*Before I edit our OAuth metadata documents to point Claude at a tunnel route (Claude Enterprise MCP tunnel, split metadata method), what else might be affected?*

The edits change `issuer` to the tunnel hostname of the authorization server's route, which has three consequences:

- **Other applications:** Check every one that validates `issuer`.
- **The MCP server:** If your authorization server writes `issuer` into its tokens, configure the MCP server to accept the old value as well as the new one.
- **The redirect after sign-in:** Any `iss` value there (RFC 9207) has to match the new `issuer` exactly. Claude refuses the sign-in on a mismatch.

If your server adds its own issuer to the redirect, as Keycloak does, use the **Tunnel OAuth configuration** connector setting instead.